Claude Platform OAuth apps handle approvals that other people give with their own Claude accounts. Signing in with Claude uses one so that users can register and log in to a product. Linked billing uses one so that customers can pay for the product's Claude usage through their own Claude organization. The app has no part to play when a product calls Claude with the credentials of the developer's own organization, and in that case the developer doesn't need to create one. Claude Platform OAuth is in beta and might not be suitable for production use.